**Filesystem-like data on an MCP server**

An MCP server may hold data that acts like files and directories, whether or not an actual physical filesystem sits behind it. To expose that data as resources (context items that clients identify by URI), the Model Context Protocol's 2026-07-28 specification provides the standard scheme `file://`. Using it carries an obligation. Path-based access is open to directory traversal attacks, and sanitizing file paths against them is a MUST-level requirement for any server delivering resources under this scheme.